A customer service director is preparing a talk for her board, which regards complaint records as the support team's private concern. She wants an executive's argument that those records matter to everyone in the company.

Chyngyz Dzhumanazarov, co-founder and CEO of the customer support automation company Kodif, makes that argument in Anthropic's Kodif case study. "There's no such thing as customer service data. Customer service data is a mirror reflecting the state of your whole business," he said. In his view, support ticket data contains invaluable insights into what is happening across the business.

He added: "We're changing the narrative that customer support can be more than a cost center—it can be a source of insights and revenue." Kodif acts on this view by using Claude in Amazon Bedrock to analyze tickets for trends and emerging problems.